**Keeping a Claude Desktop bootstrap server reachable**

After a morning when nobody at her architecture studio could get past Claude Desktop's sign-in, Hana proposes putting a cache in front of the single machine that hands out everyone's settings, so that old answers get served when it goes down.

That machine is a bootstrap server: an HTTPS endpoint that authenticates each user and returns that user's Claude Desktop configuration as JSON. Response caching is the wrong tool for its availability, because the responses are per-user and carry credentials.

Hana should instead run the endpoint across multiple replicas or regions behind a load balancer. If the configuration data lives in a database, a read replica of that store improves availability further without caching any responses.